**When a manifest names a file the plugin doesn't have**

If a Claude Code plugin's `plugin.json` lists `./commands/status.md` but no such file exists, that path is skipped at load time. The problem surfaces in the **Errors** tab of `/plugin` in the form `<component> path not found: <path>`. An author can catch it from the shell, because the existence requirement applies to all component keys and produces `Path not found` in the output of `claude plugin validate`.